To be safe, the founder of a chess-tournament pairing service added a mandatory check-in rule to a Claude Opus 5 agent on launch day. Nobody had yet seen it skip a useful consultation, and now it pauses for review before renaming a variable.

The rule is Anthropic's Opus checkpoint block for the advisor tool, a beta Messages API feature (type `advisor_20260301`) that lets an executor model consult a stronger advisor mid-generation. Using it as a default is a mistake. In Anthropic's testing, a close variant raised pass rates by roughly 7 to 10 percentage points on tasks where Opus had been under-calling. It also led Opus to over-call on tasks whose first action needs no planning, and on a mixed workload the net effect was roughly flat.

Opus executors typically consult at an appropriate rate unprompted. The founder should remove the block and restore it only after observing skipped consults that would have helped.